Before her team adopts a new bond review workflow, an operations lead at an asset manager wants to know which data tools it draws on and where its analytical know-how is written down.

For the `/review-fi-portfolio` command in the LSEG Financial Analytics Plugin, a partner-built plugin in Anthropic's anthropics/financial-services repository, the command file answers both questions. It uses three groups of tools: LSEG bond pricing, YieldBook analytics, and yield curve tools. It refers readers to `CONNECTORS.md` for the available tools. For domain knowledge on portfolio analytics and scenario analysis, it points to the `fixed-income-portfolio` skill. She can therefore read the command file for the workflow steps, `CONNECTORS.md` for the tool list, and the `fixed-income-portfolio` skill for the knowledge on portfolio analytics and scenario analysis.